A sidecar writes a new identity token to disk once an hour for a newsroom's headline suggester. The suggester works for several minutes, then loses Claude API access. It also fails whenever it restarts.

The service uses Workload Identity Federation, in which the Anthropic SDK exchanges the JWT in `ANTHROPIC_IDENTITY_TOKEN_FILE` for a short-lived access token, rereading the file on every exchange. These JWTs carry a `jti` claim, which makes them single-use by default. A refresh that finds an unrotated token fails with `jti_reused`, and so does a restarted process presenting a token it already exchanged.

The file must hold a new token before each refresh. Rotate it well within the minted Anthropic token's lifetime. With a 600-second token, the SDK first tries to refresh at expiry minus 120 seconds, or 480 seconds in, so hourly rotation is far too slow.